Search, Shopping and Performance Max are the three campaign types across which one Claude plugin manages bids, budgets and the copy of responsive search ads, as its Claude marketplace listing describes it. A user adjusting any of those three elements from Claude would be using Adspirer Search Ads, the plugin Adspirer built for Google Ads and Microsoft Advertising (Bing Ads).